A museum's visitor services lead notices that the online exhibition guide still carries last season's title. She also wants the pages to turn on their own and the backdrop to match the new show's colors.

All of this falls within what the Flipsnack connector for Claude can update on a collection, the flipbook item in a Flipsnack account. It can change the title, the description and the visibility. It can also change display settings such as the player's look and feel, the controls, the background color, auto-flip and the password.

She tells Claude the new title, asks for auto-flip and names a background color. Updating a collection is marked as destructive in this connector, so Claude asks her before it runs the change. The tool list includes `collection_update`.